**`The command was not started: this computer's disk is full (ENOSPC)`**

Claude reads this result in Claude Code when a Bash or PowerShell command never began. It looks like this:

```text
The command was not started: this computer's disk is full (ENOSPC) on the volume holding /tmp/claude-501 (Claude Code's temporary directory)
```

Each Bash and PowerShell command needs a file under Claude Code's temporary directory to capture its output. When the volume, or your quota on it, is full, that file can't be created, so nothing runs. The wording above names the directory; the form used before v2.1.309 named none.